A draft for a chess-club game annotator puts the raw random secret straight into the request that begins a club's approval to pay for Claude usage. The developer suspects that it should be transformed first.

It should. A Linked billing pushed authorization request, which your back end POSTs to `https://auth.claude.com/v1/oauth/par`, carries a code challenge made from the PKCE code verifier. The verifier is the secret that proves your back end started the approval. In Python:

```python
import base64
import hashlib
import secrets

code_verifier = secrets.token_urlsafe(64)
digest = hashlib.sha256(code_verifier.encode()).digest()

pkce_fields = {
    "code_challenge": base64.urlsafe_b64encode(digest).rstrip(b"=").decode(),
    "code_challenge_method": "S256",
}
```

The code hashes the verifier with SHA-256, encodes the digest as URL-safe base64, and strips the trailing `=` characters. Add both fields to the request body. Store the verifier on your back end, because the later code exchange sends it. Linked billing is part of the Claude Platform OAuth beta, so parameters can change.